**TypeScript version required by the Anthropic SDK for TypeScript**

The Anthropic SDK for TypeScript, published on npm as `@anthropic-ai/sdk`, supports TypeScript 5.0 and later, a range written as TypeScript >= 5.0. Version 5.0 itself is included. This requirement concerns the TypeScript language version that a project uses, and it is listed separately from the runtime requirements such as Node.js 20 LTS or later (non-EOL versions).